**Comparison: Two Times Section Weighed Claude Against Another Model**

Section is a small North American professional services firm that works on AI workforce transformation and uses Claude through the Claude Platform. Anthropic's customer case study reports two comparisons that the company made. Both are Section's own judgments, voiced by COO Taylor Malmsheimer, and the case study does not say which Claude model was used in either.

| | Strategic discussion | Building ProfAI |
|---|---|---|
| Task | Responding to an uploaded document | Powering Section's AI coach |
| Alternative | ChatGPT | GPT-4, used for the initial prototype |
| Outcome | Section consistently turns to Claude as its strategic thought partner | Section ultimately chose Claude |
| Stated reason | How Claude responds to business material | Claude's feedback and tone |

On the first comparison, Malmsheimer said, "When I upload a document to ChatGPT versus Claude, Claude feels more true to how a business person would respond." This preference is not exclusive, since Section uses multiple AI models.

The second comparison concerned a product for learners. ProfAI is an AI-powered coach that delivers personalized, contextual learning at scale, and Malmsheimer said that AI let Section "recreate the value of a personal, 1-on-1 tutor for every single student." Section picked Claude over its GPT-4 prototype for what it considered superior performance as a strategic thought partner. In Malmsheimer's words, "We've found that Claude's feedback and tone better aligns with what we need to create an engaging user experience."